Parents using a bedtime-story app should see the tale arrive bit by bit. Its developer fakes the effect with a typewriter animation that starts once Claude's whole reply has landed, so the initial wait remains.

Streaming removes the need for that trick, and how to request it depends on which Google Cloud offering the app calls.

On Claude Models on Google Cloud (Anthropic managed), streaming is a setting in the request body:

```
"stream": true
```

On Claude Models on Google Cloud (Google managed), streaming is a separate endpoint. The request goes to a URL ending in `:streamRawPredict`; the offering's other URL suffix is `:rawPredict`.

An app that calls `claude.googleapis.com` is on the Anthropic managed offering and adds the body field. One that calls an Agent Platform host such as `aiplatform.googleapis.com` points at the streaming endpoint.